**Finding user and workspace IDs in a revoke response**

User and workspace IDs sit inside nested objects in the sample response for revoking a Claude API key. The workspace ID `wrkspc_01AbCdEfGhJkLmNpQrStUvWx` is at `scope.workspace_id`, next to `type: "workspace"`. The user ID `user_01WxYzAbCdEfGhJkMnPqRsTu` occurs twice: at `principal.user_id` beside `type: "user_actor"`, and at `created_by.id` beside `type: "user"`. The sample comes from the beta Revoke API Key endpoint, `POST /v1/organizations/api_keys/{api_key_id}/revoke`, which permanently turns a key off.